**Interactive Claude artifacts for recurring work**

An interactive artifact is a working output, such as a dashboard, tracker, or interactive page, that Claude builds in a window alongside the conversation. Recurring work can benefit from one because it is built once and then reused, as with a tracker updated each week. Claude builds these on every plan, including Free. On paid plans the artifact is saved in the Artifacts tab for later use, while on the Free plan it stays with the conversation that created it.